**Q: Still on Python 3.9. Can I use `anthropic` 1.x?**

No. The `anthropic` Python SDK 1.x needs Python 3.10 or later, so a project with a 3.9 floor has to raise it as part of the move from 0.x.

The old floor can be declared in several places. Search your manifests, CI configuration, `tox.ini`, `noxfile.py`, `.python-version` and `Dockerfile` for these strings:

```
requires-python
python_requires
python-version
py39
3.9
```

Each hit that pins or allows Python 3.9 is a candidate for updating alongside the `anthropic` dependency itself.